**Q: My SSE MCP server doesn't have a certificate yet. A plain `http://` URL in my Claude Code plugin should be acceptable, I think?**

Not according to the plugin-dev mcp-integration reference, whose first best practice for SSE (Server-Sent Events) servers is "Always use HTTPS, never HTTP". SSE servers are hosted Model Context Protocol (MCP) servers that stream events over an HTTP connection, and the reference's examples use URLs such as `https://mcp.example.com/sse`.

It lists four more practices for this server type:

- Let OAuth handle authentication when it is available.
- Keep tokens in environment variables, as in `"Authorization": "Bearer ${API_TOKEN}"`.
- Handle connection failures gracefully.
- Document the OAuth scopes required.